**Q: Regex to validate a Bedrock memory store ID?**

IDs of Managed Agents memory stores in the Claude API beta on Amazon Bedrock match this pattern:

```
^memstore_(local_)?[0-9A-Za-z]{24}$
```

Each `id` starts with `memstore_`, may continue with an optional `local_` segment, and ends with exactly 24 characters drawn from digits, uppercase letters and lowercase letters. One valid example is `memstore_01Wf3kQ8tZxB2mVr7HcJ4aNd`. A validator that omits the `(local_)?` group would reject IDs that the pattern allows.

A memory store is a named container for agent memories, and its `id` is unique, unlike its `name`. You get the `id` in the response to `POST /anthropic/v1/memory_stores` and use it to attach the store to a session through `resources[]`.